`max_tokens` is the request value Claude Code reduces when a request is rejected because the input plus `max_tokens` exceeds the context limit. Re-sending the request unchanged would fail the same way, so the retry uses a smaller value. Claude Code stops retrying and compacts instead in two cases: when no reduction can fit, for example because the conversation itself nearly fills the context window, and when a retry can't shrink `max_tokens` any further.